**Decision guide: which consent route for the Microsoft 365 connector in Claude?**

*Is the Microsoft account personal?* No admin setup is needed, so neither route below applies. Team and Enterprise plans don't show personal accounts.

*Is it a work or school account?* These accounts require a Microsoft Entra tenant, and nobody in that tenant can connect Microsoft 365 to Claude until a Microsoft Entra Global Administrator gives a one-time consent. That holds on every Claude plan. Team and Enterprise plans add a second requirement: a Claude organization owner must enable the connector. Write tools are a separate, optional step.

The consent can be given in two ways.

**Choose consent through Claude when the Global Administrator has a Claude account.** The administrator uses the ordinary connection flow. They find Microsoft 365, click "Connect," pick "Work or school account" if asked, and sign in with Microsoft 365 credentials. On the permissions screen they check the box that grants access on behalf of the whole organization, then accept. Colleagues in the same tenant afterward see no consent prompt and only authenticate.

**Choose manual setup in Microsoft Entra ID when the Global Administrator has no Claude account.** It is also the route for troubleshooting the app install and permissions setup. The administrator adds two service principals to the tenant, M365 MCP Client for Claude and M365 MCP Server for Claude, and grants admin consent directly. A service principal is a service-level identity for an app registration, and these two let the apps reach the organization's data and resources through the Microsoft Graph API.